Who approves a paused custom tool call when the TypeScript SDK's session tool runner is in use with Claude Managed Agents? The developer's event loop does, because `client.beta.sessions.events.toolRunner` sends no confirmations. That loop also sends the `user.message`. After confirming, it should not run the tool itself, since execution belongs to the runner. A loop that checks `evaluated_permission === "ask"` only on `agent.tool_use` and `agent.mcp_tool_use` must therefore be extended to `agent.custom_tool_use` events.